The entity-compliance skill in Anthropic's corporate-legal plugin extends its Delaware practice of confirming entity type to every other jurisdiction whose filing regimes diverge by entity type. When a jurisdiction's reference table is populated, it must be indexed by entity type, not just by state. The skill gives two examples: the Statement of Information cadence for a California corporation versus a California LLC, and the Texas franchise tax, which it says applies to corporations, LLCs and LPs but with different no-tax-due thresholds.